**Q: Why does Legora build on Claude, and what improvement did it see?**

Legora uses Claude to power its entire legal platform. Anthropic's guide "Building effective AI agents" reports 18% higher performance across complex tasks on Legora's own proprietary large legal evaluation set. The guide names the model as Claude Sonnet and says its gains come from "consistency over large tasks and documents and accurately following complex instructions." Those strengths let Legora build flexible agentic workflows that adapt to different practice areas and client requirements. In the words the guide quotes, this helps lawyers "review and research with precision, draft smarter, and collaborate seamlessly."